`multiagent.multiagent_20261001.workflows.enabled.predefined_agents` is a read-only list in the `anthropic_beta_agent` data source of the Anthropic Terraform provider (anthropics/terraform-provider-anthropic), a data source that retrieves a Managed Agents agent. Its entries are predefined agents, meaning saved agents that a workflow run's plan can use, and each one is resolved to a specific version. Every entry carries two read-only attributes: `id`, a String, and `version`, a Number.